**What `get_alerts` requests and returns**

*Just starting with MCP and reading the Python weather example. If the alerts tool gets "ca" in lowercase, does it still work? What URL does it hit, and what does the text look like?*

Lowercase works. In the Model Context Protocol weather server tutorial for the Python SDK (2.4.0 or higher), `get_alerts` accepts a two-letter US state code and uppercases it before building the National Weather Service URL:

```python
NWS_API_BASE = "https://api.weather.gov"

state_code = state.upper()
url = f"{NWS_API_BASE}/alerts/active/area/{state_code}"
```

An input of `ca` therefore requests `https://api.weather.gov/alerts/active/area/CA`. For the text content, each alert is formatted into lines by the `format_alert` helper, and the alerts are joined with a `---` line between them:

```python
text = "\n---\n".join(format_alert(alert) for alert in alerts.alerts)
```